An editor who plans articles for a cooking website knows what she wants to find out about search terms and competing sites, but she would like to put it in ordinary sentences. She asks a colleague whether there is a way to simply ask and still receive something organized and grounded in data.

Her colleague points to the Semrush plugin for Claude, which is used in natural language. Its Claude marketplace listing describes the method this way: "All in natural language: ask a question, get a structured answer built on real data." The editor might, for example, ask which keywords to target for a series on bread baking. The data that the listing says Semrush gives access to includes 28.6 billion keywords and 808 million domain profiles. Content strategists are one of the groups for which the plugin is built, along with SEO analysts, marketers and growth teams.